Rejecting media types and lengths is the server's job, according to the contributor guide (CLAUDE.md) of Anthropic's Python SDK, anthropics/anthropic-sdk-python, so duplicating those API checks in the client is listed among the common mistakes. One exception applies: a client may need a limit to protect itself. Such a limit has to be configurable, and nothing other than `None` may turn it off. The setting that the guide points to as the model is `AgentToolContext.max_image_base64_bytes`.